**What goes in `_state.json` when I'm hill-climbing my Claude app against an eval?**

Hill-climbing means repeatedly running a fixed eval, changing the app and rerunning. In the default directory layout, `_state.json` stores both the loop's state and the report's configuration. Only the split ids (`train_ids`, `test_ids`) are required. An abbreviated example:

```json
{ "current_round": 2, "reps": 2,
  "goal": {"target": "pass", "direction": "higher", "hold": ["cost_usd"]},
  "approve_each_round": false,
  "best": {"round": 1, "test_score": 0.70},
  "train_ids": ["case_01", ...], "test_ids": [...] }
```

`goal` names what is being optimized, in which direction, and what must hold. `best.round` counts from 0, where 0 is the baseline. The file can also carry `harness_paths`, `harness_sha`, `metrics`, `perf_fields` and `prices`.